An agronomist who codes is building an irrigation advice assistant. She knows crops thoroughly, yet she is guessing at what an AI agent needs to be told, and her edits come from hunches about what might go wrong.

Developing an Agent Skill iteratively with Claude divides that work. A Skill is a `SKILL.md` instruction file that Claude loads when relevant, and three parties shape it. An authoring Claude instance identifies what the agent needs. She supplies the domain expertise, such as her watering rules. A testing Claude instance, with the Skill loaded, reveals gaps through real usage.

In practice, she gives the testing instance real grower questions, notes what it misses, and takes those notes and the current `SKILL.md` to the authoring instance. Each refinement then rests on observed behavior instead of assumptions.